# Worked Example: An External Guest Opens a Zoom App

Suppose a meeting includes a participant with no Zoom account who opens a Zoom App built on the guest mode pattern from the Zoom plugin for Claude. External guests, meaning non-Zoom users or users who haven't installed the app, enter in an unauthenticated state, and guest mode lets the app ask them for authorization progressively.

The app first looks up who the participant is. For an external guest without a Zoom account, the Zoom Apps SDK method `getUserContext` returns minimal data with no user ID, and API use is very limited. The app then tests `user.status`:

```javascript
const user = await zoomSdk.getUserContext();

if (user.status === 'authorized') {
  showFullApp();
} else if (user.status === 'authenticated') {
  showLimitedApp();
  showAuthorizeButton();
} else {
  showGuestView();
  showAuthorizeButton();
}
```

The guest matches neither named status and falls to the final branch, which handles every other value. That branch renders the guest view:

```javascript
function showGuestView() {
  document.getElementById('app').innerHTML = `
    <h2>Welcome, Guest!</h2>
    <p>You're viewing this app as a guest. Authorize to unlock all features.</p>
    <div id="limited-content">
      <!-- Show read-only or minimal content -->
    </div>
    <button id="authorize-btn">Authorize App</button>
  `;
}
```

This is the lowest of three UI tiers, with read-only or minimal content and an authorize button. Had the status been `'authenticated'`, the participant would have seen the middle tier, which offers more content than a guest gets but remains restricted and keeps an authorize button. A status of `'authorized'` leads to the top tier, where all features are available.